Incomplete group mappings remove members from a Claude Enterprise organization that uses SCIM provisioning. Group mappings enforce roles and seat tiers based on groups from the identity provider, and any member not included in a role group mapping is removed. If seat tier mapping is enabled, any member not in a seat tier group mapping is removed as well. When enabling group mapping, finish assigning all groups before saving.